The Scientific Problem Selection skill for Claude organizes its workflow around five activities. It generates ideas through structured "intuition pumps," and it rigorously assesses risk through assumption analysis. It also helps a scientist select appropriate success metrics and strategically fix parameters. Finally, it navigates decision trees for the moments when a project encounters adversity, which the workflow treats as inevitable.